Off unless listed is one way to run an MCP (Model Context Protocol) server's tools in Claude Managed Agents. If the agent needs two tools from a GitHub server, for instance, everything else that the server offers can stay disabled. Write one entry of the form `{name, enabled: true}` per wanted tool, using the bare name that the server itself reports, and collect the entries in `configs`. Then add `default_config: {enabled: false}`. Both fields belong on the server's `mcp_toolset` entry, and together they form the allowlist pattern.